**I thought computer use was the only way to get Claude to operate a web page. Still true on Claude Opus 4.8?**

No. Claude Opus 4.8 also supports the browser use tool, identified as `browser_toolset_20260801`, which is meant for tasks inside webpages. If your agent's job takes place within a web page, that is the tool to look at.

Computer use remains supported on Claude Opus 4.8 as well, through the `computer_toolset_20260801` toolset and the `computer_20251124` tool version. The two toolsets share the same `20260801` suffix, so check the prefix when you write the identifier: `browser_` for the browser use tool and `computer_` for computer use.